**Q: While setting up the self-hosted Agent Proxy, our Claude Code sessions just sit in the queue. The runner log has a `[runner:error]` line telling me to remove `--agent-proxy-url`. What's the right move?**

Contact your Anthropic account team. That's the step for this combination: sessions that stay queued, plus a `[runner:error]` line in the runner's log that says to remove `--agent-proxy-url`. While a setup error is being fixed, keep the proxy and its rules in place. Don't confuse this with sessions queued after a proxy outage on a small fixed fleet, where you bring the proxy back or fix the certificates and then replace a runner.